Prompt audit and model upgrade are the two Claude cost levers tied to model versions. Auditing prompts against the current model saved 14% on both upgrades tested, cost no quality (one gained), and ran faster through fewer tool rounds. Upgrading saved up to 40% on typical workloads and up to 87% per solved task on a coding benchmark. Exceptions exist: two upgrades cost more in some tests, and Claude Fable 5.2 scored lower on one research benchmark. SWE-bench Pro and Terminal-Bench 3 showed no loss, with a gain on most upgrades.